Claude Whiteboards, a beta feature that provides a shared board for thinking with Claude, can be started from any chat by asking Claude for a whiteboard. Example requests include "Start a whiteboard to plan our product launch," "Put the options for this decision on a whiteboard, with the trade-offs of each," and "Map this process on a whiteboard from start to finish."